**I fixed a typo in the second message of a long Claude Haiku 5.5 conversation. That's too small to matter for the thinking blocks later on, right?**

It matters. On the Messages API, a Claude Haiku 5.5 thinking block (the content block holding the model's reasoning) stays valid only while everything sent before it is unchanged. That covers the `system` prompt, the `tools`, and every earlier message. Your edit changed an earlier message, so the thinking blocks after it are no longer valid.

The test involved is called the prefix check. Failing it might or might not result in a 400 error, so your code needs to identify and handle both outcomes. To avoid the problem, keep the conversation append-only: add new messages at the end and leave earlier content as it was sent.